`agent+jwt` is the value that `typ` must have in the header of an agent identity token signed by a self-hosted Claude Managed Agents server. The receiver, an MCP server or gateway, also reads `kid` from that header and finds the key with the matching ID in `<issuer>/.well-known/jwks.json`. When the server sets `jwks_uri`, the key set lives at that URL instead. The token's signature has to verify under the matching key, and for an RSA key the algorithm is `RS256`.